Customize > Skills is where individual Skills are switched on or off in Claude on the web or in the desktop app. First, click your name in the lower left corner, go to Settings > Capabilities, and confirm that Code execution and file creation is toggled on. Team and Enterprise users won't see that toggle, because an organization Owner controls it in Organization settings, so they skip it. Next, open Customize > Skills from the left sidebar, click a skill to open it, and use the switch at the top of its page.